To make its helper seem already familiar with a dishwasher, an appliance-repair app starts each chat with a scripted Claude turn that holds the product manual. After a move to Claude API version `2026-10-21`, those chats fail with a 400 error.

The cause is the manual's position. In `2026-10-21`, the Messages API rejects any request that places a `document` block directly in an `assistant` message. The fix is to take the block out of the scripted turn and send it in a `user` message.

One case needs no change. If Claude fetched a manufacturer's page earlier in the chat and the app sends that history back, a document nested inside the web fetch tool result is still accepted. Only a `document` placed directly in the `assistant` message triggers the error; nesting inside another block does not.